**I got a NEEDS CHANGES summary from legal. What could it be asking me to do?**

In the NEEDS CHANGES template of the stakeholder-summary skill, part of the commercial-legal plugin in Anthropic's claude-for-legal repository, the checklist takes one of two forms. Either you wait until the contract returns from the counterparty, or you make a business decision, such as accepting an alternative or walking away if the other side holds firm. The template shows both:

```markdown
**What you need to do:**
- [ ] Nothing yet — I'll let you know when it's back from them.
  OR
- [ ] [Business decision they need to make: "If they won't budge on X, are you
  okay with Y, or do we walk?"]
```